**Do I have to switch on the meeting header and video tile dragging myself in Zoom Client View, or are they there out of the box?**

Both are on by default. In Client View of the Zoom Meeting SDK for Web, five UI options of `ZoomMtg.init()` default to `true`: `showMeetingHeader` shows the meeting number and topic, `videoHeader` shows the video tile header, `isLockBottom` shows or hides the footer, `videoDrag` enables dragging video tiles, and `screenShare` enables browser URL sharing. Two other display options start at `false` and need to be turned on: `audioPanelAlwaysOpen` keeps the audio panel open, and `showPureSharingContent` prevents overlays on shared content.

```javascript
ZoomMtg.init({
  leaveUrl: '/meeting-ended',
  audioPanelAlwaysOpen: true,
  showPureSharingContent: true
});
```